**Three ways to test access to signing keys**

How you confirm that Anthropic can verify an issuer's signatures depends on how the issuer was registered for Workload Identity Federation on Claude Platform. Keys supplied `inline` involve no fetch, so the question is whether the signing key has changed since registration. An `explicit_url` issuer is tested by retrieving its key set URL directly. A `discovery` issuer must serve `/.well-known/openid-configuration` under `jwks.discovery_base` or `issuer_url`, on port 443 over public HTTPS, with a `jwks_uri` that resolves. Together these make up the JWKS reachability check.